**I assumed the first content block of a Claude response is always the answer. With thinking enabled in my Go code, that assumption broke. What's the right way to read the reply?**

Check each block's type instead of relying on position. When Claude thinks, one or more `ThinkingBlock` entries come before the `TextBlock`, so the answer is no longer first. In the Anthropic Go SDK, range over `resp.Content` and use a type switch on `block.AsAny()`:

```go
for _, block := range resp.Content {
    switch b := block.AsAny().(type) {
    case anthropic.ThinkingBlock:
        fmt.Println("[thinking]", b.Thinking)
    case anthropic.TextBlock:
        fmt.Println(b.Text)
    }
}
```

The reasoning is in `b.Thinking` and the answer is in `b.Text`. On Fable and Mythos 5/5.1/5.2, Opus 4.7+ and Sonnet 5+, `b.Thinking` is empty unless the request set `Display: anthropic.ThinkingConfigAdaptiveDisplaySummarized`.